**If Fable 5 refuses while I'm streaming, do I have to open a second stream for Opus?**

*I assumed the SDK's fallback middleware only helps with ordinary requests, and that streaming needs my own reconnect logic.*

It handles streaming too. In the Anthropic Python SDK, with `BetaRefusalFallbackMiddleware` on the client, a Claude Fable 5 refusal makes the middleware splice the fallback model's events onto the stream you already have open. Enter the `BetaFallbackState` and the stream in one `with` statement:

```python
from anthropic import Anthropic, BetaFallbackState, BetaRefusalFallbackMiddleware

client = Anthropic(
    middleware=[BetaRefusalFallbackMiddleware([{"model": "claude-opus-4-8"}])],
)
state = BetaFallbackState()

with (
    state,
    client.beta.messages.stream(
        model="claude-fable-5",
        max_tokens=1024,
        messages=[{"role": "user", "content": "Hello, Claude"}],
    ) as stream,
):
    for event in stream:
        if event.type == "text":
            print(event.text, end="", flush=True)
    final = stream.get_final_message()
print(f"\nserved by: {final.model}")
```

The final message's `model` tells you which model served the turn.